A documentary editor paid to license a clip, yet his trailer was pulled after a copyright complaint, and he wants it back online. The takedown skill in Anthropic's claude-for-legal ip-legal plugin lists a §512(g)(3) counter-notice as Option B in respond mode. It fits when there is a good-faith belief the material was misidentified or removed by mistake, often because the use is licensed, is fair use, or the sender doesn't own the work. The tradeoffs are serious. A counter-notice is sworn under penalty of perjury and consents to federal court jurisdiction. It also puts the decision in the sender's hands for 10–14 business days: if they sue, the content stays down, and if they don't, it is restored. An attorney evaluates first. The next step is:

```
/ip-legal:takedown --counter
```